**Am I right that the claude-tag-oncall charts reference won't let a bare "down 12%" stand without saying what it's 12% of?**

Yes. For the volume graph, the chart of the one metric an incident moved, every percentage has to be attributed to its denominator in the same sentence. The reference phrases the test as "−12% *of what*". Absolute numbers have a matching rule: they are quoted with their load context. The reasoning given is that most metrics rise and fall with the daily cycle, so an absolute delta at midnight and an absolute delta at peak are different claims even when the number is the same.